The JWT token and the OBF token are the two credentials that a Zoom Meeting SDK transcription bot on Linux uses, according to the "Transcription Bot (Linux)" guide in the partner-built Zoom plugin for Claude. The JWT token authenticates the SDK and is generated from the app's client ID and client secret. The OBF token is for joining external meetings. The guide's JWT request goes to a placeholder auth service:

```bash
# Using zoom-oauth skill
curl -X POST https://your-auth-service.com/generate-jwt \
  -d '{"client_id": "YOUR_CLIENT_ID", "client_secret": "YOUR_CLIENT_SECRET"}'
```